The cutover to Claude Models on Google Cloud (Anthropic managed) replaces an existing Anthropic organization with a new one, because conversion isn't possible, even for an organization used with the Claude API directly. Its parts are:

1. Create the new organization first.
2. Recreate access and configuration.
3. Plan for stored resources.
4. Update the integration.
5. Shift traffic.

Item 3 matters because files, skills, batches, and Claude Managed Agents resources remain in the existing organization.